**Q: My manager wants the downsides of switching customers from bring-your-own-key to Linked billing. What should go on the list?**

Two costs. First, some features can't bill a customer, so you pay for them: Message Batches, Claude Managed Agents and billable code execution. An organization that Anthropic has limited to billing customers can't use those features.

Second, the requests run in your Claude organization, no longer under the customer's API key. Your rate limits and your data terms apply, and the customer's zero data retention, BAA, CMEK and IP allowlist don't.

Also note for your manager that Linked billing is part of Claude Platform OAuth, a Beta Service that can change and might not be suitable for production use.